An admin panel for a genealogy research service has a toggle labeled "limit spending" that staff can flip on or off for any open case. Each case is one long agent session, and the developer expects the toggle to work in both directions at any time.

Session budgets in Claude Managed Agents (beta) do not allow that. A budget is a cap on a session's spend at public list prices, and it has to be supplied at session creation. A session that began without one cannot receive one later. Removing a cap is also one-way: once it is gone, no new cap can be set on that session.

The panel should ask for the amount when a case opens and pass it as `max_list_cost.amount`, a string of whole US cents such as `"2000"` for $20. Staff who need more room can change the existing cap instead of removing it.